A trivia book publisher checks thousands of draft questions against one long style guide that is repeated in every request. Prompt caching is on, but hit rates in the background job disappoint. The developer considers sending a no-output request first to load the guide into the cache.

In the Message Batches API, which processes Messages requests asynchronously, that trick is unavailable. It is called cache pre-warming and uses `max_tokens: 0`, which is not supported inside a batch and returns a validation error. Each batched request needs `max_tokens` of at least `1`. The reason is timing: an ephemeral cache entry written during batch processing would likely expire before the follow-up request runs.

The better lever is the cache lifetime. Batches can take longer than 5 minutes to process, so the 1-hour cache duration can improve hit rates when requests share context such as this style guide.